**Q: One of our marketplaces shows `"source": "gitlab"`. I wanted to upload a quick Plugin into it next to the synced ones. Is that okay?**

It isn't possible. In the Claude API's beta Plugins API, available to Claude Enterprise organizations only, a plugin marketplace's `source` field says where its Plugins come from. The values `github`, `gitlab` and `public_git` mean the Plugins are synchronized from the Git repository that the marketplace's owner connected, and nothing can be uploaded into a marketplace of that kind. The value `manual` marks a marketplace whose Plugins are uploaded, so that is the kind an upload belongs in. To find those, call `GET /v1/organizations/plugin_marketplaces` with the query parameter `source=manual`, or check `source` on each object in the unfiltered list.